A `compaction` block in a Claude message thread response signals that input tokens reached the threshold compaction trigger (beta `compact-2026-01-12`), so the API wrote a summary and stopped, with `stop_reason` `"compaction"`. Other blocks, such as those of server tools, might appear beside it. Inspect the block's `content`: `null` means there is no summary to start a new thread from. Neither this response nor the request's messages are stored, and a continue request from the response's `id` returns a 404 error.